**Where estate plans quietly fail, according to one Anthropic skill**

Estate plans tend to break down in the gap between "what the documents say" and "what the accounts show", and the break often escapes notice until it's too late to fix. That is the claim Anthropic's Claude for Financial Advisors plugin makes in one of its skills to explain why a household's estate documents should be compared with its accounts. The skill carrying this argument is estate-and-tax-brief, which prepares a meeting-ready brief for financial advisors.